A message in the claude.ai import wizard can be the first hint that a download failed in Claude Desktop on third-party (3P), even while sessions in the Claude tab continue to run. They are running on a previously downloaded agent helper, which must stay on the device: until a download succeeds, conversations and tasks depend on it. That file is the earlier Claude CLI binary. From Claude Desktop 19.28495.1 onward, it must be Claude Code 2.1.308 or later to serve as the fallback.